A chess-training site needs a replacement credential for the game-annotation workers it runs itself. The developer's draft script has two blanks: how to authenticate the request, and where to find the new credential's expiry date.

The tool is `cma-server-admin`, the admin CLI of self-hosted Claude Managed Agents, located at the top of the release archive. It authenticates with the server API key, held in `ANTHROPIC_API_KEY` and piped in with `-key-file -`:

```bash
echo "$ANTHROPIC_API_KEY" | ./cma-server-admin mint-key \
  -base-url http://127.0.0.1:8400 -env env_01595EKxaaTTGwwY3kyXdtbs -key-file -
```

`-env` takes the environment's ID, and the local address works while the port-forward to the server is running.

`mint-key` prints the new environment key, the credential that workers poll with. The key's ID and expiry are printed on standard error, so the script should read that stream for the date. Each polling process then gets the key as `ANTHROPIC_ENVIRONMENT_KEY` and is restarted.